**Q: I heard Netflix uses Claude Code at a pretty large scale. How many developers are we talking about, and do they just count who has it switched on?**

The figure is 3,000+ developers, according to the description of the Code with Claude session "The AI-native engineer: How Netflix moves engineers up the Claude Code maturity ladder." As for what gets tracked, the description points to something beyond a simple usage count. It says Netflix scales Claude Code with a maturity model, a ladder that engineers move up, and that the model draws a line between two states: "uses AI" and "productively changes how software gets built." An engineer who merely uses the tool and one who productively changes how software is built are treated as different cases.